Signing in to Claude Code over SSH, inside a container, or under WSL2 can stall in two ways: a browser never appears, or it completes sign-in and fails to connect to `localhost`. Neither problem has to be repaired. Take the separate login URL from the terminal by pressing `c`, by selecting it, or from the output of `claude auth login`, and visit it in your local machine's browser. After sign-in, the page displays a code instead of returning to `localhost`. Enter that code at the terminal prompt that begins `Paste code here`.